Even a nullable property arrives as a plain value when a response is decoded by the Anthropic Go SDK: there is no pointer to dereference and no wrapper to unpack. A `name` that the API may send as `null` is still declared as `string`. Because a plain value can't record how it was sent, that information is kept separately, one entry per property, in a companion field that every response struct carries. That field is called `JSON`, and its entries have the type `respjson.Field`.

```go
// Illustrative response struct, shortened
type Animal struct {
	Name string `json:"name" api:"nullable"` // the value
	JSON struct {
		Name respjson.Field // metadata about the value
	} `json:"-"`
}
```